While preparing a seminar on comparative law, a lecturer wonders whether anyone is attempting to gather the law of every country into one searchable collection, since his students keep hopping between national sites.

One company that states this aim is Legal Data Hunter, whose plugin appears in the Claude marketplace. It says it "is trying to build the world's first omni-jurisdictional legal database," meaning a database that spans all jurisdictions. The wording matters if he quotes it to his class: the company describes an effort in progress, and "world's first" is its own claim about its goal. What it reports offering through Claude is access to 23M+ documents from 160+ jurisdictions in one MCP server, the connection through which Claude uses the plugin's tools.